Signal Notes is the short block that follows the message drafts in the Common Room plugin's compose-outreach skill. In 2–4 sentences, Claude is to say which signals it used and why, what it assumed, and what alternative angles exist. It then offers: "Want me to enroll [Name] in a sequence with this angle?" The offer is only a question. The skill allows enrollment only when the seller asks to send or enroll, and states, "Never enroll unasked."